The draft network list for a hotel chain's menu-updating agent has two entries: a star pattern meant to cover every company subdomain, and the domain of a free site builder where one chef posts specials. Both break the rules for `allowed_hosts`, the list of hosts that a `limited` cloud environment in Claude Managed Agents (beta) opens to sandbox code. List only hosts you operate or trust, and avoid `*.` wildcards and shared-hosting domains where anyone can publish content. A prompt injection could use any reachable host to copy files out of the sandbox.

The developer names the exact company host and drops the shared domain, using the Python SDK:

```python
environment = client.beta.environments.create(
    name="menu-updater",
    config={
        "type": "cloud",
        "networking": {
            "type": "limited",
            "allowed_hosts": ["menus.example.com"],
        },
    },
)
```